`runner.LastMessage()` returns the last message from the Anthropic Go SDK's beta streaming tool runner, the helper that `client.Beta.Messages.NewToolRunnerStreaming` creates to build each Claude message and run its tool calls. It is called after the code has finished iterating over `runner.AllStreaming(ctx)` and the events nested inside it.

```go
for events, err := range runner.AllStreaming(ctx) {
    if err != nil { log.Fatal(err) }
    for event, err := range events {
        if err != nil { log.Fatal(err) }
        fmt.Print(event.Delta.Text)
    }
}
message := runner.LastMessage()
```